The statistical summary is Part 2 of the trading comps table in the report template of Anthropic's initiating-coverage skill, kept in the anthropics/financial-services repository. It has five rows, running from top to bottom as Max, 75th Percentile, Median, 25th Percentile and Min. After the summary comes an "Implied Valuation" block, which shows the calculation that applies the peer companies' valuation multiples to the covered company's own metrics.